**Q: Two resource helpers with nearly the same name. `mcp_resource_to_content` or `mcp_resource_to_file`: how do I pick?**

Choose by where the resource is headed. Both Anthropic Python SDK helpers take a Model Context Protocol (MCP) resource returned by `await mcp_client.read_resource(uri=...)`. `mcp_resource_to_content` returns a content block for a user message, and `mcp_resource_to_file` returns a file object for upload:

```python
from anthropic.lib.tools.mcp import mcp_resource_to_content, mcp_resource_to_file

resource = await mcp_client.read_resource(uri="file:///path/to/doc.txt")

# In a message
content = [
    mcp_resource_to_content(resource),
    {"type": "text", "text": "Summarize this document"},
]

# As an upload
uploaded = await client.files.upload(file=mcp_resource_to_file(resource))
print(uploaded.id)
```

Send `content` as a user message's `content` in `client.beta.messages.create()`. The upload result exposes the file's `id`. Here `client` is `AsyncAnthropic()` and `mcp_client` is an initialized MCP session.